**Q: Claude Opus 5.6 claims a thinking block is "bound to a different conversation", yet it's definitely the same chat. Did I mix up my sessions?**

The error can occur within one chat, because it reports a failed prefix check. When you send a thinking block back through the Messages API, the API verifies that everything ahead of that block is unchanged: the `system` prompt, the `tools`, and the earlier messages. Changing any of them, such as a tool definition, makes the request fail.

On Claude Opus 5.6 the default result is this 400 error. Message Batches items are the exception: an item that fails the check gets no error by default, and the API can drop its failing blocks instead. Look for code that modifies those three parts and replace it with append-only patterns.